**Three views of one `claude plugin eval` result**

`claude plugin eval`, which runs a Claude Code plugin against a suite of test cases, presents its outcome in three forms: a summary table, a JSON result (`aggregate-result.json`) and an HTML report (`report.html`). All three render the same result data. They differ in presentation, so the choice depends on the reader: a CI script parses the JSON, while a person can read the table or open the report.